**Q: Each citation from a plain text document is exactly one sentence, right? I sized my tooltip for that.**

Not always. The Claude API splits a plain text document into sentences automatically, and a single `char_location` citation, the type returned for plain text, can cover one sentence or several consecutive ones. It won't cite anything smaller than a sentence.

In the loyalty program example of the Claude Cookbook citations notebook, which uses `claude-sonnet-5-5`, two citations held one sentence each, while another had two in its `cited_text`: "PetWorld offers a loyalty program where customers earn 1 point for every dollar spent. Once you accumulate 100 points, you'll receive a $5 reward that can be used on your next purchase." Size the tooltip for multi-sentence passages.